The string `toolu_01T1x1fJ34qAmk2tNTrN7Up6` shows up twice in the second request of Anthropic's Claude Messages API weather example. It first identifies the tool call, as the `id` of Claude's `tool_use` block. It then labels the forecast sent back, showing which call the output responds to. That second spot is the `tool_use_id` field of the `tool_result` block, and the two values must match.

```json
{
  "type": "tool_result",
  "tool_use_id": "toolu_01T1x1fJ34qAmk2tNTrN7Up6",
  "content": "Morning fog, then sun. High of 64°F, wind 15 mph."
}
```